Amara leads a small QA team and wants a script of hers to run automatically at a certain point in Claude Code's work. She doesn't know which moment to attach it to, what data the script receives, or how its exit status is interpreted, so she would like Claude to write the setup for her.

What she needs is a hook, which is tied to a hook event, receives input fields and signals its result with an exit code. The command to use is `/update-config`. Claude Code 2.1.359 (January 5, 2027) improved the hooks that Claude writes for you: `/update-config` began listing every hook event, that event's input fields, and what each exit code does. Those are the three things Amara was unsure of, and Claude has them available when she runs `/update-config` and describes the behavior she wants.